**Scoping reports by cost center**

Rafael, a controller at a construction company on Claude Enterprise, thinks in cost centers. He asks the organization's Owner to let him run Claude usage reports along those lines, but the Owner finds only groups on offer.

In delegated access to smart reports, a delegate's scope, meaning what they may report on, can be a **Group**, **Department**, or **Cost center**. Groups come from **Organization settings > Groups**. Departments and cost centers are offered only if the identity provider provisions members through SCIM with those attributes, which is what the Owner should check.

When the organization has more than one kind of scope, the first dropdown in **Manage access** selects the kind and the second selects the values. Each person can have up to 50 groups, departments, or cost centers of each kind.